**Q: We allow Claude Desktop on Windows through a Microsoft Defender certificate indicator. Do we need to touch that rule for `claude.exe`?**

Yes, if it holds only the old certificate. Claude Desktop v2.42304.0 (2026-10-15) changed the certificate that signs `claude.exe`, the bundled Claude Code helper on Windows. The helper moved to the renewed certificate that the app and its installer have used since v2.37337.1.

Any rule that holds the certificate itself is affected, and a Microsoft Defender certificate indicator is one such rule. Add the new certificate beside the old one rather than replacing it. The certificate to add is the same one that signs the app and installer from v2.37337.1 onward.